The `call-list` skill in Anthropic's Small Business plugin ends with one line on what got built, followed by the single most relevant next step and its trigger phrase. Usually that is "write this outreach" (`outreach-composer`), for leads that need an email instead of a call. Up to two others may follow: "fill my funnel" (`/grow-pipeline`) or "update the CRM" (`crm-autopilot`). The maximum is three offers, and anything the owner declined earlier in the session is skipped.